To see what is currently attached to a Claude Managed Agents session (beta), or to recover a resource ID needed for a delete, list the session's resources. Each item in the response's `data` reports its `id` and `type`. From a terminal the command is `ant beta:sessions:resources list`; over HTTP the endpoint is `GET /v1/sessions/{session_id}/resources`; and Python code calls the method shown here:

```python
listed = client.beta.sessions.resources.list(session.id)
resource_ids = [entry.id for entry in listed.data]
```